**Q: I'm new to supervising a clinic. Can I control how much of the work Claude does versus how much my students do?**

Yes. The `build-guide` skill in the legal-clinic plugin (anthropics/claude-for-legal) asks the supervising attorney to pick a pedagogy posture, a setting for how much the skills do and how much the student does. There are three: guide, assist and teach.

"Guide" is the default. Under it, the skill produces the structure, students fill in the substance, and the skill gives feedback. The `build-guide` skill calls this setting balanced and says most clinics start there. Assist shifts the work toward the skill, which produces work product that students edit, while teach shifts it toward students, who do the drafting themselves.